A travel vlogger gets an edited photo back and can't immediately tell whether Claude understood the scene she described. She would rather not study the picture to work out what was intended. The QuickDesign skill, from the anthropics/claude-plugins-community repository, addresses this for every banana edit (an image edit made with Nano Banana) that is headed for Seedance video generation.

After each such edit, Claude pauses, surfaces the image and writes one short caption saying what it sees in it. The skill's example caption is "mom standing center, phone in selfie pose, mural behind". With a line like that beside the picture, the vlogger can check that the image matches her intent without re-deriving Claude's interpretation, and she can approve or correct it before Seedance runs.